**Recognizing a stale version record from its symptoms**

Suppose sessions in a self-hosted Claude Managed Agents deployment stop getting sandboxes, both fresh and resumed, right after GKE moved the cluster to 1.37.2-gke.1325000 and before the Agent Sandbox `v1beta1` migration was complete. Read the log of the dispatcher, which hands out sandbox pods:

```bash
kubectl -n cma logs deployment/cma-dispatcher
```

The line `failed to convert object version` appears while at least one Agent Sandbox resource type still records `v1alpha1` as a stored version, and the outage lasts as long as that record does.